**Q: I'm collecting background links for an internal write-up on our Bedrock setup. Did AWS ever publish its own announcement when Claude Sonnet 4.5 arrived on Amazon Bedrock, and what should I search for?**

AWS did, in a blog post called "Introducing Claude Sonnet 4.5 in Amazon Bedrock". You can search for that title or open the post directly on the AWS blog:

https://aws.amazon.com/blogs/aws/introducing-claude-sonnet-4-5-in-amazon-bedrock-anthropics-most-intelligent-model-best-for-coding-and-complex-agents/

Anthropic recommends the post as additional reading for developers who use Claude models through Bedrock's `bedrock-runtime` endpoint, which offers the `InvokeModel` and `Converse` APIs. When you cite it in your write-up, credit AWS as the publisher and note that its subject is Claude Sonnet 4.5 on Amazon Bedrock.